# Decision guide: what a cloud deployment changes for Claude Haiku 5.5

Some choices in a move from Claude Haiku 4.5 to Claude Haiku 5.5 depend on where requests are sent and what they contain.

**Which Amazon Bedrock endpoint does the code call?** For `bedrock-mantle`, change `anthropic.claude-haiku-4-5` to `anthropic.claude-haiku-5-5`. For `bedrock-runtime`, change `global.anthropic.claude-haiku-4-5-20251001-v1:0` to `global.anthropic.claude-haiku-5-5`. A regional prefix can stand in for `global.` on `bedrock-runtime`, for the old model and the new one alike.

**Is it another cloud platform?** Use `claude-haiku-5-5`. The string to search for varies: `claude-haiku-4-5` on Microsoft Foundry and on Claude Platform on AWS, `claude-haiku-4-5@20251001` on Claude Models on Google Cloud when Google managed, and `claude-haiku-4-5-20251001` there when Anthropic managed.

**Does the application use computer use?** Replace `computer_20250124` with the toolset named `computer_toolset_20260801`. Amazon Bedrock offers a second option, because `computer_20251124` also works there.

**Does it rescale coordinates?** Code that rescales point or bounding-box coordinates needs the long-edge and visual-token limits of Claude Haiku 5.5, which are 2,576 pixels and 4,784 visual tokens. With other limits the coordinates can be wrong and no error appears.

**Does the organization have a Priority Tier commitment on Claude Haiku 4.5?** Capacity needs a separate plan, since Priority Tier is unsupported on Claude Haiku 5.5.

**Can a conversation change models midway?** If a router or fallback moves conversations between models, have it continue to send the full history of each one. Some switches drop the conversation's reasoning.